An engineering manager at a logistics company has to put a number on a training request. Four of his developers will learn to integrate Claude, and finance asks how much working time to block out and whether there is anything that shows a person finished.

The Claude Academy course "Building with the Claude API" answers both questions. It consists of 67 lessons and 8 quizzes, and its listed length is 9 hours. Learners who finish it can earn a completion badge. For his four developers, the listed length comes to 36 hours in total, and the badge gives him something to point to when each one is done.

He should schedule with one warning in mind: the course is marked as retiring soon, and its page points to what replaces it.